A font foundry's agent builds specimen pages, and its working folder contains several symbolic links, which are entries that point to another path. The developer wants the pages on a laptop and plans to drag everything into an existing project directory with whichever copy command comes to mind first.

For a session on a self-hosted Claude Managed Agents server, two habits apply when taking files out of `/workspace`, the session's working folder. First, the copying tool should be one that doesn't follow symbolic links, and `tar` is such a tool. Second, the result should be unpacked in an empty folder, not in the project directory that already has content.

The files can come from the running container or pod, or from the volume mounted read-only. Before unpacking, the developer confirms that the copy printed no error and that `tar -tf` lists the expected files.